# Before you ask for a revocation: a checklist for MCP tunnel CAs

In Claude Enterprise, the page for an MCP tunnel has a **Certificates** section that shows the tunnel's certificate authorities (CAs). An install is one deployment of the tunnel stack, for example on Helm or Docker Compose. Work through these items in order when you want a CA revoked.

1. **List every install of the tunnel.** Revoking a CA makes requests fail immediately on any install that still uses it, so a forgotten install is the one at risk.
2. **Note the release of each install.** On a release before 3.0.0, the fingerprint comes from your Anthropic account team. Ask them for it, and revoke no certificate until they have provided it.
3. **Print the fingerprint on each install that runs 3.0.0 or later.** The purpose is identification: the value tells you which CA belongs to that install.
4. **Check the shape of each value.** The fingerprint commands print the SHA-256 fingerprint of the CA certificate as 64 hexadecimal characters, in lowercase and with no colons.
5. **Compare each value with the entries under Certificates.** Write down which CA each install maps to, and see whether any install maps to the CA you plan to remove.
6. **Send the request to an Owner.** Either an Owner or the Primary Owner of the organization counts for this purpose.

The request in item 6 waits until the list from item 1 has a fingerprint beside every name. One fingerprint describes one install, and it says nothing about which CA the other installs rely on.